`organic-traffic-analyst` is the agent included in the Windsor.ai for Organic Traffic plugin in the Claude marketplace. The listing describes it as an organic search and SEO (search engine optimization) analyst for Windsor.ai. It is meant for multi-step work across Google Search Console, Google Analytics 4 (GA4), Google Business Profile, Bing Webmaster Tools, PageSpeed Insights and the SEO tools.